With a live connection to the Learning Commons Knowledge Graph, which provides academic standards and progressions, the tool calls come first and item design comes second. The instructions for those calls are in the file `references/learning-commons-kg.md`, and skipping the calls when the connection exists is labeled a critical failure. This requirement is the connected path of Step 2 (Ground in the standard) in `k12-check-for-understanding`, Anthropic's skill for building formative math checks.